**Q: Page layout in the seo-ai-visibility skill's rewrite guide: what goes where?**

The content rewrite guide of the seo-ai-visibility skill, part of Anthropic's small-business plugin, orders a web page in four parts:

1. **The answer.** The page answers its question in the first two sentences.
2. **The specifics.** Prices, timelines, what is included, what is not included, and where the business works come next.
3. **The context.** This part covers why it matters, how the work is done, and what to expect.
4. **One clear next step.** The page ends with a single action, such as call, book or ask.

The order moves from the direct answer to the supporting detail, and background material waits until the third part.